`try (var stream = ...streamStreaming(session.id()))` is the outer frame of a Claude Managed Agents reconnect in the Anthropic Java SDK (beta). The try-with-resources block opens the live event stream, and the remaining steps happen inside it. History is listed next, while the stream is open and buffering. Iteration over the stream comes third.

```java
try (var stream = client.beta().sessions().events().streamStreaming(session.id())) { // 1
    for (var past : client.beta().sessions().events().list(session.id()).autoPager()) { // 2
        // note the ids already seen
    }
    for (var event : stream) { // 3
        // process unseen events
    }
}
```

Iterating the stream directly requires Java SDK 3.3.0 or later.